**We're setting up the Product Management plugin from the Claude marketplace. It's meant to work best hooked up to our other tools, isn't it? Which ones should we connect?**

Yes, the Product Management plugin's listing recommends connecting your tools via MCP (Model Context Protocol) "for the richest experience." It names six categories: your project tracker, chat, knowledge base, design tools, analytics, and user feedback platforms. These are given as types of tool, so a team would connect whichever ones it uses in each category. The recommendation is made for the plugin as a whole, whose commands are `/write-spec`, `/roadmap-update`, `/stakeholder-update`, `/synthesize-research`, `/competitive-brief`, and `/metrics-review`.